White cards (#ffffff) sit on a near-white page (#f8f9fa) under a dark header (#1a1a2e) in the dashboards styled by `/build-dashboard`, a skill in Anthropic's Data Analyst plugin. Those three values are stored as the CSS variables `--bg-card`, `--bg-primary` and `--bg-header`. Main text uses #212529, named `--text-primary`. Labels and table headers use #6c757d, named `--text-secondary`. Text placed on the dark header uses #ffffff, named `--text-on-dark`.

```css
.dashboard-header {
    background: var(--bg-header);
    color: var(--text-on-dark);
}

.kpi-label {
    color: var(--text-secondary);
}
```